**Q: Checklist before I adopt session threads in Claude Managed Agents: release stage, header, platforms, models?**

**Stage:** beta on every platform that offers it.

**Header:** `managed-agents-2026-04-01`.

**Platforms:** the Claude API, Amazon Bedrock, Claude Platform on AWS, and Claude Models on Google Cloud (Anthropic managed).

**Models:** the supported list spans several generations. It includes `claude-fable-5-2`, `claude-mythos-5-2`, `claude-opus-5-6`, `claude-sonnet-5-6` and `claude-haiku-5-5`. Models such as `claude-opus-4-8`, `claude-sonnet-4-6`, `claude-haiku-4-5-20251001` and `claude-opus-4-5-20251101` are supported too. These are examples, not the complete list.

Session threads are the per-agent threads of a multiagent session, which you can list, interrupt and archive. Copy model IDs exactly, because two of those above, `claude-haiku-4-5-20251001` and `claude-opus-4-5-20251101`, carry a date suffix.